Before his first apply, a cloud architect at a retailer asks where his agents' memories will be kept on Amazon Bedrock, and whether he can settle that question later without disturbing anything.

In the Anthropic Terraform provider, the optional `backend` argument of `anthropic_beta_bedrock_memory_store` sets where the memory store's memories are kept. Omitting it or setting it to null means `{"type": "managed"}`. When `backend` is written out, its nested schema requires a `managed` attribute.

The choice can't be changed after create. Terraform cannot update `backend` in place, so configuring a different value replaces the resource: it is destroyed and re-created. Replacing a memory store deletes it, and Terraform refuses to do that while `deletion_protection` is `true`, its default. The architect should therefore treat `backend` as a decision made at creation, and leaving it out gives him the managed backend.